`/math-proof:siege`, a skill of the math-proof plugin for Claude Code, sets three launch rules for its subagents. Claude is not to pass a `model` to the Agent tool, so judges and workers run on the session's own model. A whole wave, the batch of workers that answers one set of questions, is launched in one message so that those workers run in parallel. No subagent is ever to be run in the background.